# Tabletop exercise: a phone left in a taxi

This drill prepares Claude Enterprise administrators to use the beta Admin API request `POST /v1/organizations/users/{user_id}/sign_out`, which needs a `write:members` key and the header `anthropic-beta: admin-user-sign-out-2026-10-08`. The facilitator reads each prompt, and the group answers before hearing the note.

**Prompt 1.** Kenji's unlocked phone is gone. What does the request accomplish?
*Note:* It ends all of his account's sessions on every browser and device, not just the phone. Every browser, computer, or phone he registered as trusted for sensitive actions loses that status and must be registered anew. Anything already stored on the phone stays there.

**Prompt 2.** Kenji objects that he also has an individual Claude plan and a second organization.
*Note:* Both are affected. Sessions, trusted devices, and push-notification registrations belong to his account. Only the OAuth tokens are confined to the organization that makes the call.

**Prompt 3.** The audit log export shows a sign-in for Kenji three minutes after the request.
*Note:* Send the request again. A sign-in already under way can finish during the call or up to 5 minutes later. The Activity Feed can reveal the same thing. Neither records sign-ins to apps such as Claude Code, so if one was in progress, resend after 5 minutes.

**Prompt 4.** A manager asks whether all access under Kenji's name has now been cut.
*Note:* It hasn't. These survive the request:

- API keys
- OAuth tokens for other organizations
- OAuth tokens issued to his account
- Claude Code cloud sessions
- Routines that run on a schedule or on GitHub events
- Computers linked to Cowork

Kenji also keeps his seat and role and can sign in again immediately.